**Q: Is there a way to let Claude work with the data we keep in NetSuite? I'd like to ask it questions about our numbers.**

Yes. The Claude marketplace has a NetSuite listing at claude.com/marketplace/plugins/oracle-netsuite, and its stated purpose is to connect Claude to NetSuite data for analysis and insights. The listing describes itself as "A flexible and scalable way to connect Claude to NetSuite and use AI to query and analyze NetSuite data." Querying and analyzing are the two activities that description names, which matches what you want to do. The page carries an "Add to Claude" link and a list of the tools that come with the connection, among them `ns_runReport` and `ns_runSavedSearch`.